An internal console for a podcast-production tool lists everything the team has created, and the designer wants two buttons on every row: "Remove" and "Shelve". The developer needs to know which rows can really offer both.

The Claude Managed Agents SDKs (beta) split the resources into groups, so the buttons must depend on the row type:

| Resource | `delete` | `archive` |
| --- | --- | --- |
| Environments, Sessions, Vaults, Credentials, Memory Stores | yes | yes |
| Session Resources, Files, Skills, Memories | yes | no |

A vault row can call `client.beta.vaults.delete` or `client.beta.vaults.archive` in Python or TypeScript. A row for a single memory gets only `client.beta.memory_stores.memories.delete`, although its parent memory store has both. Agents and Session Threads need a third layout, since they are archive-only, and Memory Versions offer just `redact`.